Answering documentation questions, building extensions and installing a server are three separate needs when working with VillageSQL, which is MySQL with extensions. One Claude marketplace plugin has a skill for each of them: `vsql-docs`, `vsql-extension-builder` and `vsql-install-server`, in that order. Alongside the three skills sits Villagesql Docs, a component connecting to villagesql.com. All four items come in the plugin named VillageSQL Skills.